Every time the wording of a library's book-recommendation agent changes, a volunteer reruns a shell script full of one-off calls to update it. The agent runs on Claude Managed Agents, and the library has never used Terraform for anything. The volunteer has seen that Anthropic publishes a Terraform provider and wonders whether to learn it.

Here the recommended tool is the `ant apply` command of the Anthropic CLI, `ant`. The deciding question is whether the project already uses Terraform. Where it doesn't, `ant apply` is the recommended way to manage Managed Agents resources, ahead of the Anthropic Terraform provider (`anthropics/anthropic`). The provider is also in beta, with breaking changes to be expected. The library should replace its script with `ant apply`.